**Code artifacts: part of Delete chat or a separate call?**

*Mapping out a Claude Enterprise cleanup job on the Compliance API. Do I need an extra step for code artifacts?*

You do need the extra step. Removing a chat leaves two groups of code artifacts in place. The first group is those that Claude created inside the chat. The second is those that a user created by sharing content from the chat. Both groups are removed through their own Compliance API endpoint, Delete code artifact. Delete chat covers the chat, its messages, and the files attached to those messages, so a `claude_chat_deleted` confirmation says nothing about code artifacts. Plan the job as two operations: the chat delete, and then Delete code artifact for the artifacts.